Recurring headaches have been troubling a high school band teacher, and she isn't sure which kind of doctor treats them. With the Vital Care Finder plugin for Claude, she doesn't have to know the specialty first. The plugin accepts either a type of doctor or a medical issue, so describing the headaches in her own words is a valid starting point. It also needs a location, given as a ZIP code or as a city and state. A third input is optional: she can add her insurance carrier or her specific plan to filter the results. If she has her insurance details handy, she includes them; if not, the description and the location are enough to search.